A floor of 2,000 words with a goal of 3,000 applies to the part of the equity research report that sets out projection assumptions, while the part analyzing scenarios has a floor of 1,500 words and a goal of 2,000. These two sections, Projection Assumptions and Scenario Analysis, are the ones marked critical in the word-count table for Report Assembly, which is Task 5 of the initiating-coverage skill in the equity-research plugin of the anthropics/financial-services GitHub repository.